A third-year associate is handed a case file and told to map the claims to their elements, put the events in order, prepare questions for a witness, check the list of withheld documents and write part of the brief.

Anthropic's Claude for Legal repository supplies five commands for this in its litigation-legal plugin. `/litigation-legal:claim-chart` builds an element chart for either a patent or a civil cause of action. `/litigation-legal:chronology` builds or updates a chronology from sources and uploads. `/litigation-legal:deposition-prep` produces a deposition outline tied to case theory. `/litigation-legal:privilege-log-review` does a first-pass privilege log review with flags. `/litigation-legal:brief-section-drafter` drafts a brief section in house style.

He treats each result as a starting draft. Outputs from the Claude for Legal plugins are for attorney review and are not legal conclusions, so a lawyer verifies them before anything is filed.